# How to fetch a Connector Request Block with curl

These steps retrieve a Claude Enterprise organization's Connector Request Block, the object that stops members from asking for one directory connector. The endpoint belongs to the beta Connectors API of the Claude API, which is not offered to Claude Platform (Claude Console) organizations or to organizations with HIPAA readiness enabled.

**1. Pick a credential.** An Admin API key works if it holds the `read:connectors` scope or the `read:org_audit` scope. A Compliance Access Key with `read:compliance_org_data` also works, but that scope is accepted only while the Compliance API is enabled. Store the key in `ANTHROPIC_API_KEY`.

**2. Set the connector.** Put the connector's directory listing ID in `DIRECTORY_CONNECTOR_ID`. It fills the last segment of `GET /v1/organizations/connector_request_blocks/{directory_connector_id}`, which retrieves the block for one directory connector.

**3. Send the request.**

```bash
curl https://api.anthropic.com/v1/organizations/connector_request_blocks/$DIRECTORY_CONNECTOR_ID \
    -H 'anthropic-version: 2026-10-21' \
    -H 'anthropic-beta: ce-connectors-2026-09-16' \
    -H "Authorization: Bearer $ANTHROPIC_API_KEY"
```

**4. Read the result.** A 200 response has this shape, shown with placeholder values:

```json
{
  "created_at": "2019-12-27T18:11:19.117Z",
  "directory_connector": {
    "id": "id",
    "description": "description",
    "directory_url": "directory_url",
    "name": "name",
    "type": "directory_connector",
    "url": "url"
  },
  "type": "connector_request_block"
}
```

The top level holds a `created_at` timestamp, a `type` of `"connector_request_block"`, and the nested `directory_connector` object. That nested object has its own `type`, `"directory_connector"`, next to `id`, `name`, `description`, `url` and `directory_url`.